**Q: I'm new to Claude and keep hearing about a monthly recap. What kind of thing does it actually show me?**

The monthly recap shows how you work with Claude each month. Anthropic's Claude changelog entry titled "Monthly recap is now available on mobile" pictures the recap on a phone, and three items appear in that picture: a headline for the month, the most active day, and the peak hour. You can open the recap in the Claude iPhone and Android apps or on the web, provided you are on a Free, Pro, Max, or Ultra plan with memory turned on. Anthropic noted that the feature was rolling out and might not be on every account yet.